**From `"elicitation": {}` to declared modes**

An MCP client once announced elicitation support with a bare `"elicitation": {}` that named no mode. With two modes available, form mode for in-band requests and URL mode for out-of-band interactions in the browser, the client has to list the ones it handles:

```json
{"capabilities": {"elicitation": {"form": {}, "url": {}}}}
```

This requirement was listed as a breaking change in the Model Context Protocol proposal SEP-1036, "URL Mode Elicitation for secure out-of-band interactions", created 2025-07-22 with Final status. Any later revisions are in the current specification and its changelog.